**Q: Having verified a Claude Enterprise MCP tunnel release for Kubernetes once, do I need to learn a different procedure now that we're adding a Docker Compose host?**

**A:** No. Release verification is one step, shared by Helm and Docker Compose deployments of the tunnel stack, so the procedure you followed for Kubernetes is the one you follow for the Compose host. The timing is also the same: verify the release before you deploy.

What does differ between the two methods is how you identify the release of an existing deployment. An install made with `helm` shows its chart version through `helm list -n mcp-tunnel`. On Docker Compose, you find the release by the image digests in the deployment directory's `.env` file.